Code quality decided one Japanese cloud integrator's choice among several AI agentic coding solutions. An initial pilot, as Anthropic's customer story tells it, produced practical code fitted to the company's technology stack, with exceptional accuracy and faithfulness to instructions. The company was Classmethod and the tool was Claude Code, chosen because, in Classmethod's words, "the quality of the generated code was significantly superior to that of other products."